"Can we buy a few more months of front-of-the-line handling?" asks the engineering lead of a tax-preparation assistant built on the Claude API. Her company signed up for reserved capacity some time ago, and filing season is approaching.

The reserved capacity is a Priority Tier commitment: a number of input and output tokens per minute, for a specific model version and a set duration, whose requests the Claude API prioritizes over all others. Service tiers are now legacy, and Priority Tier capacity commitments are no longer available for purchase. An organization that already holds a commitment can continue to use Priority Tier through its contract end date, so the lead should check whether that date falls before or after the busy months. For guaranteed capacity, the route is to contact Anthropic sales at https://claude.com/contact-sales.